Instructions hidden by malicious actors in a web page, an email, or a document may be invisible to a person, but they can steer an AI agent into actions that the person never intended. This attack is called prompt injection. Anthropic names it as the main risk for any AI agent that acts in a browser, and says that its own extension, Claude in Chrome, shares that risk.